# On-call runbook: compaction requests are failing

**Scope.** Services calling the Claude API with on-demand compaction (beta `compact-2026-09-04`), where one request obtains a signed `compaction` summary block and later requests send it back.

**Step 1. Read the status.** A 529 `overloaded_error` with `error.details.error_code` `compaction_unavailable` is a temporary server problem in producing or reading a block. Retry and stop here. A 400 needs a changed request.

**Step 2. Read both the code and the message.** Some 400s carry an `error.details.error_code` starting with `compaction_`. Parameter errors, such as a field that can't accompany `compaction`, have a message only, and most messages say what to remove or resend.

**Step 3. Check the conversation being compacted.**

- `compaction_nothing_to_summarize`: `messages` has no `user` or `assistant` content. Send at least one such message.
- The last `assistant` turn ends in an unanswered tool call: send its tool results, then compact.
- A thinking block is `bound to a different conversation`: on a model with preserved thinking, it failed the prefix check. Handle that error in code, then compact.

**Step 4. Check the block being sent back.**

- `compaction_block_misplaced`: delete the summarized messages in front of it.
- `compaction_signature_invalid` or `compaction_content_mismatch`: restore the original `signature` and `content`.
- `messages.0.content.0.compaction.citations: Extra inputs are not permitted`: something added a field such as `citations: null`.
- More than one block: keep the newest.

The target is one block, first in `messages`, exactly as returned.

**Step 5. If an SDK tool runner sent the request,** inspect its task budget, which it passes along unmodified. A value in `output_config.task_budget.remaining` (`outputConfig.taskBudget.remaining` in Java and PHP, `OutputConfig.TaskBudget.Remaining` in C# and Go) causes a 400. Unset it.